Paralegal Grace is setting up calendar reminders for a company covered by California's privacy law. A resident has just asked for deletion of his personal information, and she needs the dates for the first reply and the full answer.

According to the `compliance-check` skill in Anthropic's Legal Productivity Plugin (GitHub repository anthropics/knowledge-work-plugins), consumer requests under the CCPA/CPRA (California Consumer Privacy Act / California Privacy Rights Act) run on two timelines. Receipt must be acknowledged within 10 business days. The substantive response is due within 45 calendar days, extendable by 45 days with notice.

The units differ, so Grace counts business days for the acknowledgment and calendar days for the full response. If the company needs the extra 45 days, notice is the condition. The skill provides no legal advice and says to always verify current requirements with authoritative sources, because they change frequently.